**The `flagged_messages:read` scope**

`flagged_messages:read` is the access token scope for reading the flagged messages listed in a Safety Case, a case that Anthropic sends your organization to investigate. It applies on Claude Platform, with the Safety Cases API (beta, part of the Compliance API). Getting a token with this scope requires the admin role in your Claude Console organization. Its reach is organization-wide: a token obtained for one workspace still covers all the workspaces in that organization.